**Q: I pinned an agent to the US once in its config in Claude Managed Agents. Is that a one-time setting with no ongoing cost?**

You set it once, but the price effect continues. When an agent's model configuration pins `inference_geo` to `"us"`, model requests in sessions running that agent are served from US-based infrastructure and priced at 1.1x the standard rate. It's the same multiplier that applies to US-only Messages API calls on Claude 4.6 and later models.

So an agent on Claude Opus 5.6 with that pin pays 1.1x on its model requests in session after session. The pin can be overridden per session at session creation. An agent with no pin follows the workspace's default inference geo on each request, and `"global"` routing is charged at standard pricing.